Anthropic's directory is where someone who builds a Claude plugin can publish it. A plugin packages skills, MCP connectors, commands, and agents into one unit that people add to Claude. The builder publishes by submitting the plugin to the directory, and Anthropic checks it before listing it. Once the plugin is published, people on Free, Pro, Max, Ultra, Team, and Enterprise plans can find it and add it.